Five near-identical date-validation helpers have piled up in a gym-booking backend, and a maintainer deletes the extras by hand after each session with her Claude Fable 5.2 coding agent. She would prefer that the agent tidy the structure as it goes.

One system prompt sentence tells the model that the code is its own:

```text
You are the owner and long-term maintainer of this codebase, and its design is up to you.
```

It makes Claude Fable 5.2 much more likely to fold duplicates into one shared function. In Anthropic's testing on small coding tasks, consolidation happened in under 10 percent of runs without the sentence and in about 75 percent with it. The price was roughly 70 to 80 percent more output tokens, plus changes that nobody had requested. She should introduce the sentence in new conversations, since changing `system` on a stored one can trigger a 400 error.